**Our company wants to block certain Claude Code mods from running at all. Can one mod veto another?**

Yes. Claude Code calls this a policy mod: a mod that your organization lists in `prependPlugins`. A mod listed there can refuse another mod before that other mod loads, so it acts at load time rather than after the unwanted code is already in place.

The example policy mod for administrators, `acme-guard`, shows the idea. It stops a mod whose code starts a process with `$.process.run`, and it lets in a mod that calls nothing the policy blocks. You can check this allow-or-refuse behavior from your shell with `claude plugin test`, which runs a mod's tests with no session, sign-in, or network.